**Span content** and **Workspaces** are two settings of a Claude API OpenTelemetry destination in the Claude Console. **Span content**, located in the **Traces** section, selects the content mode and has two options: **Metadata only** and **Full content**. **Workspaces** determines which workspaces' spans the destination receives and has three options: **All**, **Selected**, and **All except**.